A controller at a small crypto fund wants the firm's Binance and Kraken accounts brought into Tres Finance, and she asks what the process involves before she starts. The exchange flow of the tres-wallets-upload skill, part of the TRES Finance plugin for Claude Code, covers this job. It runs in six steps, labelled EX-1 to EX-6, and the skill instructs Claude to follow them in order without skipping, merging or reordering any:

1. EX-1 shows the integration guide and lets the user pick an exchange.
2. EX-2 fetches the credential fields that exchange requires.
3. EX-3 collects the credentials in conversation.
4. EX-4 adds the account to a queue.
5. EX-5 gets final confirmation.
6. EX-6 creates the accounts in a batch.

She reaches this flow by choosing "Exchange Accounts" when first asked what to add. The skill requires the TRES Finance MCP to be connected.